Someone who has a learning goal and wants it matched to suitable Coursera material can use a plugin that plays the part of an AI learning advisor. Searching Coursera's catalog and delivering content require that the Coursera connector be enabled first. The plugin that converts the goal into a personalized Coursera experience in this way is called Learn with Coursera, and its listing appears in the Claude plugin marketplace on claude.com.